After a trial month, the operations lead at a video studio decides that editors should go back to linking Dropbox to Claude with their own logins. During the trial, Claude signed everyone in automatically, and she needs to find the off switch.

The automatic sign-in came from Claude-issued auth, a beta identity source within Enterprise-managed auth on Claude's Team and Enterprise plans. An admin sets it up for each connector and turns it off in that connector's settings. She goes to Organization settings > Connectors, selects Dropbox, opens its Managed authorization settings, and chooses "Disable."

From then on, users connect to the service themselves. Existing sessions end when the connector's access token expires or is revoked, and token lifetimes are managed by the connected authorization server.